The "Always ask" permission, which has Claude request your approval before each use of a connector tool, is set on the web or in Claude Desktop. Go to Customize > Connectors, select the connector, open the Permissions tab to see Tool permissions, and choose "Always ask" on the tool's row. The choice is overridden if you pick "Always allow" for that tool or for its group, including in a chat or on your phone. The option is rolling out gradually on paid plans, and Team or Enterprise organization settings may keep it from appearing.